An animation studio builds a storyboard tool on a Claude Console organization. Its developer hears that a partner company sorts people into groups and manages spending limits by API, and she wants to do the same.

The partner is a Claude Enterprise (claude.ai) organization, and those endpoints belong to the part of the Admin API that only Claude Enterprise can call. The Enterprise-only list covers groups, custom-role reads, Claude Academy enrollments, the Spend Limits API and the Plugins API. Three more are Enterprise-only and also in beta: the Claude Tag API, the project tag endpoints and the Claude Code Managed Settings API.

A Claude Enterprise organization calls the Admin API with an Enterprise Admin API key created in claude.ai. The studio's Console organization can't call any of these endpoints, so her plan has to rely on the resources that Console does have, such as workspaces and workspace members.